Checking that Zoom can really deliver Video SDK recordings to an Amazon S3 bucket happens in two parts. Zoom first confirms the credentials by performing PUT, GET and LIST operations over HTTP on the bucket. The customer then records an actual Video SDK session and looks in S3 for the resulting files. These are the last two steps of configuring BYOS, Zoom's Bring Your Own Storage feature, as laid out in the Zoom plugin for Claude.